"Run in background" is an option for a running skill, added in Claude Code 2.1.337. It is available in Desktop, cloud and Remote Control sessions, but not on third-party providers. A skill that should remain in the conversation can opt out by setting `background: false` in its frontmatter:

```yaml
background: false
```